A successful call is no proof that the system prompt changed in a running TypeScript Agent SDK session. System prompt options are fixed when the session starts, so values supplied later are accepted without error and the original ones remain in use. Starting a new session is the way to change them. This limit applies to `applyFlagSettings()`, the streaming-input-mode `Query` method that updates other settings without a restart.